**Strange one: I removed a route from our Claude Enterprise MCP tunnel, ran `helm upgrade --reuse-values`, and the route is still there. Why?**

The flag is the likely cause. With `--reuse-values`, Helm can keep a route that you deleted. For the tunnel, leave the flag off and hand Helm the complete values file with `-f values.yaml`:

```bash
helm upgrade mcp-tunnel \
  oci://us-docker.pkg.dev/anthropic-public-registry/charts/tunnel:<chart-version>@<chart-digest> \
  -n mcp-tunnel \
  -f values.yaml
```

Use the chart version and digest that you recorded, and make sure `values.yaml` holds your full configuration rather than only the lines you changed. If your install has a name other than `mcp-tunnel`, substitute it. Afterward, watch the rollout with `kubectl -n mcp-tunnel rollout status deployment/mcp-tunnel`.